A statement like "no maintenance event in the window" has to be backed, in a Claude for Manufacturing investigation, by the query that came back empty; the same holds for saying there was no prior nonconformance report. Numbers get matching treatment: each limit, mean, ratio, count or cluster share in the output is listed beside its computation. All of this is gathered in a mandatory part of the evidence appendix that remains internal when the customer pack is redacted. The `root-cause-capa` skill calls it the figures block.